**`issuer_id`, `match` and `target` in a federation rule update**

These three fields behave in specific ways in the Claude API's Update Federation Rule endpoint (`POST /v1/organizations/federation_rules/{federation_rule_id}`). `issuer_id` is immutable. `match`, which holds the rule's match conditions, is replaced as a whole object when set, and every populated matcher field in it must pass. `target` is also replaced whole when set, and is currently always a `service_account` target.

```json
{
  "target": {
    "type": "service_account",
    "service_account_id": "svac_01SDCCSbTxrXDpWc1phhtcfK"
  }
}
```